**Review comments: a pull request that adds async tools**

The change makes a slow build tool async on the Claude API. The application now tells Claude through the Messages API that a call is still running and sends the final result later. The pull request also adds a short README section with three statements:

> 1. The model name comes from configuration, and we assume every model supports async tools.
> 2. Async tools are ZDR eligible, so conversations stay eligible on message threads.
> 3. ZDR eligibility implies HIPAA eligibility.

**On statement 1.** Only select models support the feature. Since the model is configurable, add a check before the first request. On the Claude API, the Models API exposes `capabilities.async_tools.supported` for a model, so read that value and enable the async path only when it shows support.

**On statement 2.** The first half is right with a condition: async tools are eligible for zero data retention (ZDR), and restrictions apply to Covered Models. Outside a message thread they store nothing additional. The second half is wrong. A message thread isn't ZDR eligible, and once the conversation is on one, the thread's retention applies to all of it, including calls whose results haven't arrived yet. Please describe the threaded and unthreaded cases separately.

**On statement 3.** Remove it. The two statuses differ for this feature. Requests to `/v1/messages` that include the wait tool, which Claude calls when it has nothing to do until a result arrives, or that include `status: "running"` tool results are not HIPAA eligible.